**Loading a Claude Code plugin without a marketplace**

A Claude Code plugin stopped needing a marketplace in order to load as of version 2.1.157 (May 29, 2026), provided it sat in a `.claude/skills` directory: plugins there were picked up automatically. To get a starting structure into that directory, the release also supplied a scaffolding subcommand that takes the plugin's name as its argument. For a plugin called `my-plugin`, the subcommand is `claude plugin init`:

```bash
claude plugin init my-plugin
```